**Q: We send questions back on an RFQ and sometimes never hear anything. How long does rfq-to-quote wait, and what does it do then?**

In the rfq-to-quote skill of the Claude for Manufacturing plugin, an unanswered inquiry surfaces as "stale" once an interval passes. That interval comes from `MFG_RFQ_STALE_DAYS`, from the profile, or from the default of 5 business days, per the `customer-inquiry-intake` skill. The stale inquiry carries its provisional bid/no-bid recommendation and the questions still open, so the estimator can either quote it with exclusions or drop it deliberately. An inquiry that was declined is never surfaced as stale, since it has already been decided.